**Q: Blank cell in the trade matrix. Zero or filled in?**

Neither. The trade-study-report skill in the Claude for Manufacturing plugin requires every option (candidate design) to be scored against every criterion, and it treats an empty cell as "a gap, not a zero." Claude is told to report which option and which criterion are missing a score, and never to impute a value to fill the hole. The skill gives a practical reason: once a filled-in guess sits in the table, nobody can tell it from a real score, and it gets weighted and ranked exactly like one. This check belongs to the validation that happens before anything is computed.